A small team runs a furniture store's support assistant on AWS. They are tired of pasting a Claude credential into each new deployment by hand and would rather have AWS vouch for their code.

Workload Identity Federation (WIF) on Claude Platform does this. The AWS workload obtains an OIDC identity token that AWS has signed and exchanges it to authenticate to the Claude API.

The token can come from two paths:

1. **AWS STS `GetWebIdentityToken`**, the recommended path. It works anywhere the workload has AWS credentials: Lambda, EC2, ECS, and EKS.
2. **The Kubernetes projected-token path**, an alternative for EKS workloads only. It has fewer configuration steps but works only inside a pod.

The support assistant runs as an ECS task, so the projected-token path is not available to it, and the team uses `GetWebIdentityToken`.